The **Organization Analytics connector** setting in Claude for Government affects what Ask Claude, the admin portal's question panel, can read. While the setting is off and locked at the tenant level, Claude isn't given usage or credit reports, though it can still tell that a limit has been reached. If the setting is off but not locked, Claude can still read those reports.